**Q: In the GL Reconciler template, I'm guessing the `reader` sends back a free-text summary of whatever it found in the statements. Is that how it works?**

No, free text is not what comes back. The `reader` is the tier of the GL Reconciler managed-agent template (Anthropic's anthropics/financial-services repository) that handles counterparty and custodian statements, which are outsider-authored and may carry adversarial instructions. It returns JSON only, and that JSON is constrained in two ways: it is length-capped, and it is schema-validated. The validation is done by `scripts/validate.py`. Anyone checking how the `reader`'s output is validated should start with that script.